Whenever a meal kit subscriber writes "skip it, cancel this week's box," the Claude chatbot replies with a link to a form, and a staff member does the rest by hand. The developer wants the chat itself to find the order and cancel it.

Tool use on the Claude API covers both halves. A support agent can read live data, such as looking up customer information or retrieving order details, and can act on the customer's behalf, such as canceling orders.

With client-side tools, the definition does not perform the work. Claude returns a `tool_use` block with a name and arguments, the application executes it, and the outcome goes back in a user message (Python):

```python
{
    "role": "user",
    "content": [
        {
            "type": "tool_result",
            "tool_use_id": tool_use_id,
            "content": f"{result}",
        }
    ],
}
```

Anthropic's "tool use: customer service agent" cookbook recipe outlines the approach.